**MCP Filesystem Server configuration for Claude Desktop on macOS**

The Filesystem Server, a local Model Context Protocol (MCP) server, is configured on macOS with a `filesystem` entry under `mcpServers` in Claude Desktop's `claude_desktop_config.json`:

```json
{
  "mcpServers": {
    "filesystem": {
      "command": "npx",
      "args": [
        "-y",
        "@modelcontextprotocol/server-filesystem@2.4.1",
        "/Users/username/Desktop",
        "/Users/username/Downloads"
      ]
    }
  }
}
```

This tells Claude Desktop to start the server with access to the two listed directories. Replace `username` with the actual computer username. List only directories that Claude may read and modify, since the server runs with the user's account permissions.